`errorCode` (TypeScript), `ErrorCode` (C#), `errorCode().orElse(null)` (Java), `getErrorCode()` (PHP), `ErrorCode()` (Go), `error_code()` (Rust) and `error_code` (Python) read the error code that an error event may carry. An error event is an error that the Claude API sends inside a started stream. The value is compared with the wanted code, such as `"enforced_spend_limit_reached"`, written `:enforced_spend_limit_reached` in Ruby, `anthropic.ErrorCodeEnforcedSpendLimitReached` in Go and `ErrorCode::EnforcedSpendLimitReached` in Rust. The latest SDK version is needed. Inside a Python `except anthropic.APIStatusError as e` branch:

```python
if e.error_code == "enforced_spend_limit_reached":
    print("\nSpend cap:", e.api_message)
else:
    raise
```